**Four kinds of content missing from Claude Tag's feed events**

Secrets, path prefix text, path pattern text, and a Bundle's instruction text are each left out of the Claude Tag Activity Feed events that concern them. The first three never appear in a credential event or a rule event, where a rule is a domain entry or the hosts and paths that get a Bundle credential. The instruction text is absent from `ccr_agent_proxy_profile_updated`, the event recorded when a Bundle's instructions, repositories, or plugins change. This applies to Claude Tag, whose API is a beta for Claude Enterprise organizations only.